A client that cannot deal with invalid JSON in tool input should keep the Claude API's default behavior, which buffers and validates each parameter. That means not setting `eager_input_streaming` on its tools. The field has two further exclusions. Server tools, including `mcp_toolset`, `code_execution` and `web_search`, do not have it as a valid field, and requests that are not streamed simply ignore it.